**Reaching the organization's Bundle limit (Claude Tag API, beta)**

Claude Tag caps the number of Bundles, the resources that hold Bundle Domains and repository access, for an organization. Once that cap has been reached, the beta Claude Tag organization API reports it as a 400 error. This limit concerns the organization's count of Bundles, whereas `domain_limit_exceeded` concerns the Bundle Domains inside one Bundle. The code for the organization-wide case is `bundle_limit_exceeded`.

```
error_code: "bundle_limit_exceeded"
```